A data analytics copilot runs several long SQL exports per conversation. Its recovery code permits one resend of the full history per chat, on the theory that a fresh start cures the problem. The second export's result fails with the same 404, and the chat stalls.

The copilot combines async tools with message threads, the Messages API beta (header `message-threads-2026-08-12`) that holds a conversation on the server for a short time. Replaying into a new thread with `"thread": {"type": "create"}` delivers one result, but the repair isn't permanent. The new thread can expire too. On some threads, each request carrying a later result returns `thread_not_found` again.

Keep your own copy of the history after every replay, and handle the 404 whenever a late result (an async call's outcome sent afterward) goes out. If most late results would outlive the thread, send the conversation without `thread`.